Claude Tag read-only mode has to be turned off by an organization owner before certain refused changes can be made at all, since the Claude Tag API doesn't offer them whether the mode is on or off. Examples include making a refused setting change on the Slack defaults (Claude Tag's **Slack** page in claude.ai), disconnecting a Slack workspace or Enterprise Grid, and attaching a Claude Tag Bundle to a group direct message. The API is a beta for Claude Enterprise organizations only.